**Planning a rollout: 12 AWS accounts and 3 Google Cloud projects all need our Anthropic programs. Is there a cap on links?**

Yes. By default, an organization can link 10 accounts on each cloud, where linking means proving that you administer an AWS account, Google Cloud project, or Azure subscription. Your 3 Google Cloud projects fit, but 12 AWS accounts exceed the default by two. Beyond the limit, Anthropic's Verification Portal says "Account limit reached".

Count more than your own links when you plan. Organizations that are linked together in the portal share the limit, so any accounts they have linked on a cloud use up the same 10.